`billing_policy` is an optional Claude Messages API parameter, listed in the beta reference, that declares which organization is billed for a request. The value below bills the customer behind the user profile named in the `anthropic-user-profile-id` header instead of your organization. If that customer has not linked an Anthropic organization to the profile, or has not allowed your organization to bill it, the request is rejected rather than billed to you. Omitting the field or sending `"bill_to": "self"`, the default, bills as usual. Message Batches does not currently support `"bill_to": "user_profile"`.

```json
{"type": "billing_policy", "bill_to": "user_profile"}
```